Working through a practice exercise, a paralegal student wants a short list of what an auto insurer basically owes someone who files a claim: how fast to respond, when to pay, and what to say when refusing.

One compact version appears in the sample Acme Insurance claims manual, a made-up insurer's document in Anthropic's claude-cookbooks repository. Its Section 8.1 says all handling must comply with the NAIC Unfair Claims Settlement Practices Model Act as adopted in each state, and it summarizes five core obligations. The insurer should acknowledge claims promptly, investigate promptly and fairly, and affirm or deny coverage within a reasonable time. It should offer fair settlement when liability is reasonably clear. Any denial needs a written explanation citing specific policy language. This is the manual's summary, and it ties the duties to each state's adopted version of the model act.